**Deciding how a file should reach Claude**

Where a file is, how big it is and how many requests include it determine the best way to send an image or PDF on the Claude API. Ask these questions in order:

1. Is the file available at a public URL? Send it by URL.
2. If not, is it large or needed in many requests? Upload it once with the Files API and send the returned file ID.
3. If neither applies, encode it as base64 text and include it in the request.